`quality-clauses.md` is a reference file of the supplier-quote-request skill in the Claude for Manufacturing plugin, published in the GitHub repository anthropics/claude-plugins-official. It defines quality clauses as the requirements a supplier must meet to be allowed to ship a part. The file treats these clauses as part of the price and says they belong in the quote request rather than in the purchase order issued afterwards. Its reasoning is that a supplier quoting without the clauses is quoting a different job.